Planning can use a lot of context in Claude Code. When you want implementation to start from the approved plan alone, with the planning conversation cleared away, the plan-mode approval menu can offer that in one step: an option listed first and labeled **Yes, clear context and …**. It accepts the plan, wipes the conversation context and starts the work. The option is absent until you enable it, since the setting behind it defaults to `false`. Add `"showClearContextOnPlanAccept": true` to a user, project, local or managed settings file to get it.